A machine-learning researcher reading a benchmark asks his usual question: had the models already seen the answers during training? For Binder Gauntlet's PD-L1 back-test, in Anthropic's life-sciences repository, the back-tests page raises this itself. Every known binder in the test has a public PD-L1 co-crystal structure, an experimental structure of the binder and target together. Structure predictors are trained on that public database, so some of the complexes may be partly recalled. The page draws two points from this. Recall did not rescue atezolizumab, durvalumab or KN035, which the screen of ESMFold2 and Protenix scored like non-binders despite their public structures. It may, however, flatter the binders that were found, a group that includes avelumab, BMS-936559 and the de novo binder DBL2_02.